`attachments` is the structured slot that references images, screenshots and generated files in an eval built with `/claude-api build-eval` for a Claude-powered app. The files themselves are saved as sidecar files, meaning separate files outside the JSON, and the reference lets the eval report show them inline. The slot appears in two places: on the `results.jsonl` row for input artifacts, and on the turn in `traces/<id>_rep<k>.json` for output artifacts.